Developers who want a paused turn to continue without writing their own resume step should use `@anthropic-ai/sdk` 0.121.0 or later. Starting with that release of the Claude TypeScript SDK, the beta tool runner, which loops over messages and executes tool calls, resumes on its own any turn whose `stop_reason` is `pause_turn`. The runner is created with `client.beta.messages.toolRunner`.